**The life of a storage destination, action by action**

A storage destination is the connection between your Amazon S3 bucket and Enterprise Frontier Safeguards (EFS, in beta) on Claude Platform on AWS. If your IAM principal uses a custom policy, each stage in its life depends on an `aws-external-anthropic` action allowed on `Resource: "*"`.

*Connection.* Connecting the destination takes `RegisterAccountExternalStorage`.

*Testing.* Running **Test setup** in the Claude Console takes `ActivateAccountExternalStorage`. Workspaces can use the bucket once the test passes.

*Everyday administration.* `ListAccountExternalStorages` lists your destinations, `GetAccountExternalStorage` shows a single one, and `UpdateAccountExternalStorage` changes a destination's display name.

*Observation.* Your own logs show who reaches the bucket. Go to **Event history** in AWS CloudTrail and choose `us-east-2`; a bucket located elsewhere doesn't change that choice. Look at the `AssumeRole` calls into the IAM roles that your setup created, all of which should come from the Anthropic AWS account named in your setup file. To record object reads, writes and deletes too, follow the guidance titled "Anthropic's calls in AWS CloudTrail".

*Removal.* `DeregisterAccountExternalStorage` deletes a storage destination, and the S3 bucket itself is not deleted. Holding the permission doesn't make removal always possible. After a workspace uses your bucket, the bucket is tied to the organization and you can't delete its storage destination. Treat that tie as permanent.